An essay-coaching app lets students ask questions about their drafts. The developer wants to highlight the exact span of the essay that each piece of feedback rests on, and has been searching the draft for phrases that the model quoted.

Citations on the Claude API replace that search. An essay is prose, so the plain text document type is the best fit: it is meant for simple text documents and prose. The developer sends the essay in a `document` block with `"citations": {"enabled": true}`, and the API automatically chunks it into sentences, so the app needs no splitting code.

Citations of plain text point to character indices. These are 0-indexed, meaning the essay's first character is position 0, and the end index is exclusive. The app can use those two positions to draw the highlight over the student's text.